**The redirect URL in our Sign in with Claude integration shows the nonce, scope and code challenge in the address bar. Can those travel server to server instead?**

Yes, through a pushed authorization request (PAR). Your back end sends `state`, `nonce`, `scope`, `redirect_uri`, the code challenge and the other values straight to `auth.claude.com`, authenticated with its client assertion, and receives a short-lived `request_uri`. The browser then carries just your client ID and that `request_uri`. A public client makes the same request without an assertion.

One exception: when a desktop, CLI or mobile app starts the sign-in for a confidential client, the values go in the URL, because the app doesn't hold the client assertion. Sign in with Claude is a beta service, and its endpoints can change.